**Q: Where do the model, system prompt and tools get set in Claude Managed Agents? I keep expecting them on the session, since that's the thing I start each time.**

They belong to the agent object. In Python you pass `model`, `system` and `tools` to `client.beta.agents.create`, for example `model="claude-opus-5-6"` and `system="You are a senior code reviewer."`. A session then points at that agent through its `agent` parameter and runs with the agent's configuration.

There is an exception for a run that needs different values. The `agent` parameter of `client.beta.sessions.create` has a form called `agent_with_overrides`, which lets a session override the model, system prompt or tools. Those overrides are scoped to that single session, so they don't carry over to other sessions that use the same agent.